# Questions and answers: stderr logging for MCP servers in Python and TypeScript

**Which call writes a log line to stderr in a Python Model Context Protocol (MCP) server?**

A logger from the standard `logging` module, used inside an async tool function:

```python
import logging

from mcp.server import MCPServer

logger = logging.getLogger(__name__)
mcp = MCPServer("reports")


@mcp.tool()
async def fetch_report(report_id: str) -> str:
    """Fetch a report by id."""
    logger.info("Fetching report %s", report_id)
    return f"Report {report_id} is ready."
```

**What is the TypeScript equivalent?**

It is `console.error`, called in the handler passed to `server.registerTool` before the result is returned:

```typescript
import { McpServer } from "@modelcontextprotocol/server";
import { z } from "zod";

const server = new McpServer({ name: "reports", version: "1.0.0" });

server.registerTool(
  "fetch_report",
  {
    description: "Fetch a report by id.",
    inputSchema: z.object({ reportId: z.string() }),
  },
  async ({ reportId }) => {
    console.error(`Fetching report ${reportId}`);
    return {
      content: [{ type: "text", text: `Report ${reportId} is ready.` }],
    };
  },
);
```

**How do the imports differ?**

Python imports `MCPServer` from `mcp.server`, and TypeScript imports `McpServer` from `@modelcontextprotocol/server`. The capitalization of the class name differs between the two languages.

**Why stderr and not stdout?**

With the local stdio transport, the host application automatically captures messages on stderr (standard error). Messages logged to stdout (standard out) interfere with protocol operation, so a local server should not log there in either language.

**Can a server send its logs through the protocol instead?**

That mechanism, `notifications/message`, is deprecated as of protocol version `2026-07-28`. The alternatives are structured logs to stderr for stdio servers and OpenTelemetry for servers on any transport.